**Q: We're pinned to an older Anthropic SDK for Claude on Amazon Bedrock (`bedrock-runtime`). Can we still attribute requests to end customers with user profile IDs?**

Yes, by adding the field yourself. An earlier SDK version leaves the request unattributed otherwise, and Amazon Bedrock doesn't read the `anthropic-user-profile-id` header. Put `user_profile_id` at the top level of the request body with `extra_body`, or with your language's equivalent:

- TypeScript: `body`
- Ruby: `request_options: {extra_body: {...}}`
- PHP: `extraBodyParams`
- Java: `.putAdditionalBodyProperty()`
- Go: `option.WithJSONSet()`
- C#: `MessageCreateParams.FromRawUnchecked()`
- Rust: `.extra_field()`

The TypeScript and C# options replace the entire body, so include all request fields there. In every language, keep the remaining body fields unchanged.